Two kinds of version have to stay aligned when the Zoom Meeting SDK is used in a React Native app: that of the React Native wrapper and that of the native Meeting SDK. The partner-built Zoom plugin in anthropics/knowledge-work-plugins gives this advice in its Meeting SDK React Native setup guide, which also notes that the native iOS and Android artifacts are not bundled for all workflows. The wrapper in question is the npm package `@zoom/meetingsdk-react-native`.